Slack Connect and Enterprise Grid each create a kind of group DM, a Slack direct message among several people, where Claude Tag doesn't answer. If someone from another company is in the group DM through Slack Connect, Claude stays silent, and no setting changes that. On Enterprise Grid, Claude also gives no answer when the people in the group DM share no workspace.